**One set of instructions, every project**

Hannah freelances across nine client repositories. She pastes the same paragraph about changelog style into Claude Code each time she switches projects, and she assumes that making it permanent means building a full package.

A standalone skill is enough. A skill is a set of `SKILL.md` instructions that Claude loads when relevant, and when she saves one in this directory, it is available in every project on her machine:

```
~/.claude/skills/
```

No plugin is involved. A Claude Code plugin bundles several components into one installable unit, but none of the main components depends on that bundling. Skills, subagents (helpers Claude delegates to), hooks (commands run at lifecycle points) and MCP servers (tool servers) can each be set up alone.